A logistics company runs several Claude-powered tools, including a dispatch helper and a customer chatbot, and token use jumped last week. The platform lead needs to slice the total several ways until the cause appears.

For a Claude Console organization, the legacy Usage and Cost API covers this through `/v1/organizations/usage_report/messages`, called with an Admin API credential. Seven dimensions are available: API key, workspace, model, service tier, context window, data residency and speed. Each serves as a filter, which narrows the report to matching usage, and as a grouping, which splits results by that dimension's values. He might begin with `group_by[]=model` to find the model that grew, then restrict the report to particular workspaces with `workspace_ids[]`. If he needs more dimensions, the beta Usage and Cost Analytics API, recommended for new integrations, has more grouping and filtering options.